Anthropic's growth-pulse skill, part of the small-business plugin, instructs Claude to always check cost per lead against spend before recommending a budget change in either direction. Its gotchas file illustrates this with a saturating paid-social channel, one running out of audience, where cost per lead rose from USD 31 to USD 68 as spend tripled. The good answer there advises the owner to "hold budget flat and fix creative before adding more."